Keiko leads an on-call engineering group that lives in three tools: Datadog, Notion and Slack. When she looked at having IT grant Claude access to them centrally during the beta period, they were missing from the supported list, so she set the idea aside.

The list has since grown. When enterprise-managed authorization for Claude's MCP connectors became generally available, it added support for Datadog, Notion, and Slack, as Anthropic announced in the Claude changelog. These three joined Asana, Atlassian, Canva, Figma, Granola, Linear, and Supabase.

Enterprise-managed authorization lets admins provision MCP connectors, which link Claude to outside services, through an identity provider, starting with Okta. Keiko can ask her IT admins to provision the three connectors that way on the company's Team or Enterprise account. Her engineers then get connector access automatically on first login.